**Q: Am I right that from February 23, 2026, a signature alone isn't enough for my Zoom Meeting SDK bot to join an external meeting?**

Yes. The bot-authentication reference in the partner-built Zoom plugin (anthropics/knowledge-work-plugins) names February 23, 2026 as the cutoff. Before that date, a bot joining an external meeting could supply a ZAK or an OBF token but did not have to. Starting on that date, one of the two is required.

A ZAK (Zoom Access Key) token authenticates the bot as a Zoom user. An OBF (On-Behalf-Of) token ties the bot to a specific user who is present in the meeting. Either one meets the requirement, and the JWT signature is needed in both cases.